`from_shared: vocabulary` is the block that supplies the glossary on math worksheets in Anthropic's `k12-lesson-differentiation` skill. It sits under the Vocabulary heading and draws its terms from the `shared` data used by all tiers. The renderer that produces the page formats the term–meaning pairs on its own, so the skill tells Claude never to type a pipe-character table into a `text` field.

```markdown
## Vocabulary
[`from_shared: vocabulary` — the renderer formats the term–meaning pairs itself; never type a pipe-character table into a `text` field]
```